**One of our users uploaded a plugin and got no confirmation prompt. I believed Claude Desktop on 3P always asks about non-org plugins. Bug?**

Probably not, since there are version-specific exceptions. In Claude Desktop 20.10192.0 or later on third-party (3P), no question appears for a plugin that starts nothing on the device by itself. An example is a plugin holding only remote MCP servers and skills that don't pre-approve tools with `allowed-tools`. When Claude Desktop can't determine what a plugin starts, for instance because it can't read the plugin's files first, it does ask. Version 20.3155 has its own rule: it doesn't ask about an uploaded plugin that contains only text and nothing that can run code or give Claude a tool.